**Q: Is `compact_20260112` the beta header I send to turn on compaction in the Claude Messages API? I keep seeing two spellings.**

No, those are two separate identifiers with separate jobs. Threshold compaction, the beta feature that summarizes older context when input tokens reach a trigger, uses both on the Messages API:

- `compact-2026-01-12`, written with hyphens, is the required beta header.
- `compact_20260112`, written with an underscore and an unbroken date, is the edit type, and it belongs in `context_management.edits`.

The header gives the request access to the beta, and the edit opts the request in to compaction. The trigger defaults to 150,000 input tokens and must be at least 50,000.